**Q: Added `cache_control` to one short tool. No cache write. Why?**

The likely cause is length. In Claude API prompt caching, a cache breakpoint, the spot marked with `"cache_control": {"type": "ephemeral"}`, writes nothing when the content up to that point is under the minimum length. Adding the marker does not guarantee a write.

What counts is the content up to the breakpoint, in the order tools, system prompt, messages. Tools come first, so a breakpoint on the last tool has only the tools to count, and a single short definition may fall below the minimum. A consequence shows up when you later edit the system prompt: you get no partial cache read for those tools, because nothing was written at their breakpoint.